Customers of a drone-mapping service report a stitching bug that began after one particular commit. The developer's prompt opens with instructions to switch to that commit and move the folder, which the agent has to carry out before any investigation.

Both choices belong in the `github_repository` resource of a Claude Managed Agents session. The `checkout` field accepts `{type: "branch", name: "main"}` to select a branch or `{type: "commit", sha: "..."}` to select a specific commit. The separate `mount_path` field overrides the directory the repository is cloned into. In the TypeScript SDK:

```ts
resources: [
  {
    type: 'github_repository',
    url: 'https://github.com/owner/repo',
    authorization_token: process.env.GITHUB_TOKEN,
    checkout: { type: 'commit', sha: suspectSha },
    mount_path: '/workspace/stitcher',
  },
],
```

Each field is optional. Without `checkout` the default branch is used, and without `mount_path` the clone lands in `/workspace/<repo-name>`.